**Was it the script or a person?**

Tomás automates budgets with a nightly script, yet the organization's spending ceiling keeps moving. He has been asking colleagues in chat whether anyone edited it by hand.

Anthropic's Compliance API activity feed (`GET /v1/compliance/activities`) shows where each change was made. Three activities cover org-level spend limits: `platform_spend_limit_created`, `platform_spend_limit_updated` and `platform_spend_limit_deleted`. Each carries a `request_source` field with one of three values: `"console"` for a change made in the Claude Console, `"admin_api"` for a change made through the Admin API, and `"unspecified"`.

```
GET /v1/compliance/activities?activity_types[]=platform_spend_limit_updated
```

Since his script works through the Admin API, entries marked `"console"` point to edits in the Claude Console. `request_source` is optional and may be null, so Tomás labels entries that are missing it, null or `"unspecified"` as unknown origin instead of guessing.